**Why SEP-1613 was written**

SEP-1613, a Model Context Protocol (MCP) proposal created on 2025-10-06, addressed a gap: the MCP specification at that time did not state which JSON Schema version embedded schemas should use. Community discussion showed implementations split between draft-07 and 2020-12. The proposal named three consequences of the ambiguity. Clients and servers that assumed different versions hit validation failures, SDK ecosystems diverged from one another, and developers were left to pick a version arbitrarily. Its answer was to make JSON Schema 2020-12 the default.